**New to Claude Code here. I know CLAUDE.md is some kind of instructions file, but what am I actually supposed to put in it?**

Put in the facts that Claude should hold all the time. That is how Anthropic's June 18, 2026 article on steering Claude Code describes the purpose of CLAUDE.md, and its examples are build commands, monorepo layout, and team conventions. The guidance matches how the file loads: a root CLAUDE.md is read at session start and stays in context for the entire session, and every line costs tokens whether or not it is relevant. Step-by-step procedures are a different kind of content. The same article says those belong in skills, stored in `.claude/skills/`, whose full body loads only when invoked.